The Android host app in a Zoom Video SDK Flutter integration has two baseline requirements in the Zoom plugin's Flutter setup guide. Its app module must set `minSdk` to at least `28`. It also needs runtime permissions for the camera and the microphone, and the guide adds Bluetooth connect permission where that applies. The Zoom plugin is a partner-built Claude plugin in Anthropic's knowledge-work-plugins repository.